A product manager is planning around a Model Context Protocol (MCP) change her team proposed. It is waiting for formal review, and she wants to know when it will be heard and why a later proposal is ahead of it.

MCP Core Maintainers review Specification Enhancement Proposals (SEPs) with `in-review` status during the release cycle's review window, which runs from 6 months before release until the soft freeze date. Release managers publish the agenda and proposal links 2 weeks before each meeting, so she can watch for her SEP there. The order of the SEP review queue explains the overtaking: release managers sort it first by roadmap alignment and only then by the date each proposal became ready for review.